Proud of finding the bug in a moving-company quote assistant on Claude Opus 5.5, a developer redirects the comparison script's output to a file and starts attaching it to a public issue.

That file shouldn't leave the machine. The script is `prefix_diff.py`, which compares consecutive captured Claude API requests to find edits that break preserved thinking, the check tying each `thinking` block to the conversation before it. Beside each verdict it prints attribution lines that quote the changed content:

```text
messages[2] (user) content[1] (text) removed: {"text":"<reminder>Answer in one sentenc...
```

Here the quote is a reminder, but the lines quote whatever changed, and captures are end users' unredacted conversations. The output is sensitive and is not shared. The `--json` output of the companion script `drop_block_probe.py` has no message content and can be shared after it is searched for part of the API key or token.